**Q: Which Claude API endpoints list our workspaces and create a new one?**

Both operations live at `/v1/organizations/workspaces`, one of the Claude API's Organization endpoints:

```
GET  /v1/organizations/workspaces
POST /v1/organizations/workspaces
```

Send a `GET` for List Workspaces, which lists the organization's workspaces. Send a `POST` to the same path for Create Workspace, which makes a new one. Neither call has a workspace ID in its path. Operations on one existing workspace, such as retrieving or updating it, use the longer path `/v1/organizations/workspaces/{workspace_id}` instead.